**I figured each tool discovered through tool search forces strict mode to build a new grammar. Should I stop deferring tools?**

That isn't necessary on Claude 5.5 and earlier models. There, `defer_loading` acts independently of grammar construction for strict mode. The Claude API builds the grammar from the full list of tools, deferred or not, so a tool that loads dynamically was already part of the grammar, and grammar caching is preserved.

Prompt caching holds up too, for a different reason. Deferred tools stay out of the system-prompt prefix, and a discovered tool is appended to the conversation history as a `tool_reference` block, leaving the prefix untouched. The grammar behavior described here is specific to Claude 5.5 and earlier models, so don't assume it for later ones.